A food-delivery app asks Claude to phrase order-delay apologies. When the API is overloaded the app should use a canned message, when a request times out on the server it should record that separately, and any other server fault should page an engineer.

The Claude Python and TypeScript SDKs map these cases to three classes. `OverloadedError` is raised on a 529, which means that the API is temporarily overloaded. `GatewayTimeoutError` is raised on a 504, when the request timed out while processing. `InternalServerError` catches every 5xx, including 500, 504 and 529, so it must come last:

```python
try:
    text = write_apology(order)  # the app's own Claude call
except anthropic.OverloadedError:
    text = canned_message()
except anthropic.GatewayTimeoutError:
    record_timeout()
except anthropic.InternalServerError:
    page_engineer()
```

In the C# SDK the matching classes are `AnthropicOverloadedException` (529), `AnthropicGatewayTimeoutException` (504) and `Anthropic5xxException` (every 5xx).